**`reach` on a `BetaPlugin` object**

`reach` is a field of the `BetaPlugin` object that Create Plugin (`POST /v1/organizations/plugins`) returns. It describes how far the Plugin's served version, the one claude.ai gives to members, reaches. The field holds one of three strings, `"contained"`, `"privileged"` or `"remote"`, and it is `null` when the version is not classified. Create Plugin belongs to the Plugins API, which only Claude Enterprise organizations can use. Claude Platform (Claude Console) organizations and organizations with HIPAA readiness enabled do not have it.